Linked billing in Runlayer, currently in beta, has Anthropic bill the customer for Claude usage in Runlayer and offers two ways to pay: an existing Anthropic commitment, or pay as you go. Two limits apply. Some credits can't be used, and any subscription that Runlayer charges is billed separately. Runlayer is the Claude-powered AI security and enablement platform listed in the Claude Marketplace.